Release Notes on Claude Platform consist of dated entries. An entry may add or change a model, a feature, a parameter or a default, so the recent entries show what is new or different on the platform and when it happened. The notes are published at `https://platform.claude.com/docs/en/release-notes/overview.md`, a URL that returns Markdown when fetched.